# Planning and measuring work in the Canopy specification

Canopy is a JIRA-like project management app described in `prompts/canopy/BUILD_PLAN.md`, a specification written for an autonomous coding agent to build from. The file sits in Anthropic's GitHub repository anthropics/riv2025-long-horizon-coding-agent-demo, which was made for the AWS re:Invent 2025 demo and is now archived and unmaintained. Among the pages it calls for are a sprint planning view, a roadmap view, a reports dashboard, project settings, global search, user profile settings and a keyboard shortcuts reference.

Short-range planning belongs to the sprint planning view. Capacity is expressed in story points, the numeric estimate attached to an issue. Users filter the backlog, then drag issues into the sprint or bulk-add a selection, and an auto-assign action works from component ownership. The view compares committed points with capacity and warns when the sprint is over capacity. Pressing "Start Sprint" sets the sprint's status to active.

Longer-range planning happens on the roadmap, which deals in epics, the issue type that groups child issues. Each epic is a horizontal bar whose length is its duration from start to due date. Dragging a bar adjusts its dates, resizing its ends changes the duration, and the timeline zooms by day, week, month or quarter. Dependency lines between epics are marked as a future feature.

Two charts on the reports dashboard then measure the outcome. The burndown chart plots story points remaining against sprint days, with a gray dashed ideal line, an actual line and scope changes indicated. The velocity chart uses bars to set committed against completed story points for the last 5–10 sprints and adds an average velocity line.